**Q: Am I right that the sample queries in a data-context-extractor domain file should use our actual table and column names instead of generic ones?**

Yes. The tips for domain files in the data-context-extractor skill, part of Anthropic's Data Analyst plugin, say to keep sample queries runnable by using real table and column names. A related tip ranks real query examples above abstract descriptions and sums this up as "Show don't tell". The same list also says to note nested/struct fields explicitly because they trip people up. The domain template writes such fields in the form `[struct_name].[field_1]`, followed by a description.